`discovery` mode on a Workload Identity Federation issuer for the Claude API requires a public issuer, because Anthropic has to fetch the public keys itself. For Idira Secure Workload Access (SWA), that means Anthropic must be able to reach the SWA trust domain's issuer. If it can't, `discovery` mode does not fit, and you give Anthropic the public keys through another JWKS source mode, that is, another way of supplying the issuer's key set.